**Q: My prompts are fairly short, around 1,500 tokens. I assumed the prompt caching threshold on Opus 4.8 matches Opus 4.7. Is that right?**

No, the threshold changed. For prompt caching on Claude Opus 4.8, the minimum cacheable prompt length is 1,024 tokens, which is lower than the minimum on Claude Opus 4.7.

A 1,500-token prompt clears that minimum, so its length doesn't stop it from being cached on Claude Opus 4.8. A prompt under 1,024 tokens falls short of it. If your code decides whether to use prompt caching based on a length check written for Claude Opus 4.7, update the number to 1,024 for requests to `claude-opus-4-8`.